Suppose Claude in your Docs site project and Claude in your Payments API project have been passing questions back and forth since you picked **Always allow**, and you want that to end. In Claude Code Projects (public beta), the fix is in the project's own settings. At claude.ai/code or in the desktop app, go to **Project settings > General** and switch off **Let this project and other projects message each other**. Be aware that this also wipes the project's saved **Always allow** decisions for messages.